**Q: My Claude Code plugin has a dozen agents and `agents/` is getting messy. Can I sort them into subfolders, or will Claude Code stop finding them?**

Subfolders work fine. Claude Code loads a plugin's agent files recursively, so it picks up any Markdown agent nested below `agents/`. The folder structure does affect the agent's scoped name, which is built from the plugin name, every subfolder name, and the file name, joined with colons.

In a plugin called `my-plugin`, this layout:

```text
my-plugin/
└── agents/
    └── review/
        └── security.md
```

produces an agent named `my-plugin:review:security`. Moving an existing agent into a subfolder therefore changes its name. A frontmatter `name` or a listing in the `agents` manifest field alters the result further.